**Briefing: what the Ordinal connector lets Claude do after a post is published**

The Claude marketplace listing for Ordinal, a social media platform for B2B teams, says its connector lets Claude work inside an Ordinal workspace so that a user can move from idea to published post and "from published post to results, without leaving the conversation." This briefing covers the second half of that path.

**Distribution.** Claude can boost posts to Slack. It can also track Amplify links, which are used to see who engaged. Three tools relate to this: `ordinal_list_slack_boosts`, `ordinal_list_amplify_links` and `ordinal_list_amplify_engagers`.

**Measurement.** Analytics can be pulled in three areas: post performance, follower growth and LinkedIn account trends. The tool list includes `ordinal_get_analytics`.

**Response.** Claude can triage LinkedIn comments and @mentions, and it can reply or react from connected accounts. The tools here are `ordinal_list_linkedin_monitoring_comments`, `ordinal_list_linkedin_monitoring_mentions`, `ordinal_list_linkedin_monitoring_posts` and `ordinal_get_linkedin_mention`.

**Condition to check.** LinkedIn comment and mention monitoring is not present everywhere. It is available only on workspaces where it has been enabled, so a team planning to triage comments through Claude needs a workspace that has it turned on.